**Four ways to talk to Claude Design without writing a careful paragraph**

Nate Parrott, a product designer at Anthropic, wrote on July 24, 2026 about how he communicates with Claude Design, Anthropic's beta tool for visual work. Several of his methods avoid composing long prose at the keyboard, and each suits a different moment.

| Method | When it fits | What it takes |
|---|---|---|
| Prepared prompt | Before any design exists | Dictating with the voice button, typing in a phone's Notes app, or recording a voice note on a walk and pasting the transcript later |
| Paper sketch | A layout is in your head but you have no words for it | Drawing it on paper and uploading a photo |
| Point and talk | You want to comment on one element | Dictation enabled on your device |
| Queued messages | Claude is still working on the previous turn | Sending several messages at once, or simply continuing to talk |

The prepared prompt reflects Parrott's first principle: do the thinking away from the computer and tell Claude what you need up front, so it can carry out your vision when you sit down.

Pointing replaces description. You click the element you mean, select "comment", click into the comment box and speak, and your words appear there as though typed. No paragraph is needed to identify which button or heading is under discussion.

Queuing differs from the other three because it concerns timing. A finished result is not a precondition for the next request, so new changes or tasks can be prompted while earlier work continues.